# Lab Exercise: Swap One Tool for Another (Python, Claude Haiku 5.5)

**Objective.** Use mid-conversation tool changes, a beta feature of the Claude API, to reveal a forecast tool and then withdraw a weather tool without editing `tools`. Send the beta header `inline-tools-2026-09-15` or `mid-conversation-tool-changes-2026-07-01` on the requests. The SDKs type these blocks on `client.beta.messages`.

**Part 1: declare both tools.** The flag `defer_loading` makes a tool start hidden.

```python
city = {"type": "object", "properties": {"city": {"type": "string"}}}
tools = [
    {"name": "get_weather", "description": "Get weather", "input_schema": city},
    {"name": "get_forecast", "description": "Get 5-day forecast",
     "input_schema": city, "defer_loading": True},
]
```

**Part 2: reveal the forecast tool.** Changes are content blocks on a system message appended to `messages`. The block's `tool` field identifies the target with a `tool_reference`.

```python
messages.append({"role": "system", "content": [
    {"type": "tool_addition",
     "tool": {"type": "tool_reference", "name": "get_forecast"}},
]})
```

**Part 3: withdraw the weather tool.** On a later turn, append the user's message first and the removal second.

```python
messages.append({"role": "user", "content": "What about this weekend?"})
messages.append({"role": "system", "content": [
    {"type": "tool_removal",
     "tool": {"type": "tool_reference", "name": "get_weather"}},
]})
```

**Questions.**

1. *Why does the order in Part 3 matter?* The system message that carries a `tool_removal` must sit immediately before an assistant message or be the last entry in `messages`. Reversing the two lines would put a user message after it.
2. *Is the placement still valid once Claude's reply is appended?* Yes. The removal then sits directly before an assistant message.
3. *When does `get_forecast` enter the model's context?* It enters at Part 2, when the `tool_addition` surfaces it.